At a regional bank, the branch-locator assistant signs its outgoing Claude requests through a custom authentication class built on `httpx`. The developer upgrading to the `anthropic` Python SDK 1.x wonders whether that class can stay as it is.

It cannot, because 1.x replaced `httpx` with its maintained fork `httpx2` as the HTTP layer. Every HTTP object handed to the SDK or received from it must come from `httpx2`, and that includes custom transports, auth flows and event hooks. In the module that defines the class, the import changes, along with the references that use it:

```python
# before
import httpx

# after
import httpx2
```

Since the project now imports the package directly, it should declare `httpx2>=2.0` among its dependencies. Code that uses `httpx` for something unrelated to the SDK can be left alone. An application that prefers not to edit imports can instead call `httpx2.alias_httpx()` at the top of its entry point.